**`client.beta.organization.workspaces.rate_limits` (Anthropic Python SDK, beta)**

This beta resource handles the rate limits of one workspace through two methods. `list(workspace_id, **params)` sends GET /v1/organizations/workspaces/{workspace_id}/rate_limits and returns `SyncPageCursor[BetaWorkspaceRateLimit]`. `update(rate_limit_id, *, workspace_id, **params)` sends POST /v1/organizations/workspaces/{workspace_id}/rate_limits/{rate_limit_id} and returns `BetaWorkspaceRateLimit`. In `update`, the rate limit ID comes first and `workspace_id` must be passed by keyword.

```python
# client: an SDK client; params: request parameters
limits = client.beta.organization.workspaces.rate_limits
limits.list(workspace_id)
limits.update(rate_limit_id, workspace_id=workspace_id, **params)
```